**I exported my AWS region, ran `ant`, and saw no errors. Safe to assume I'm hitting Claude Platform on AWS?**

Silence doesn't prove it. Anthropic's `ant` CLI has no client to construct for Claude Platform on AWS. It goes there when two environment variables are both set: `AWS_REGION` and `ANTHROPIC_AWS_WORKSPACE_ID`, the ID that routes requests to your Claude workspace. You set only the first, and a missing workspace ID doesn't throw an error.

Set both variables, then confirm the setup:

```bash
export AWS_REGION=...
export ANTHROPIC_AWS_WORKSPACE_ID=...
ant auth status
```

One command is excluded. With both values set, `ant` commands other than `ant beta:worker` go to Claude Platform on AWS, so don't count on these variables to redirect `ant beta:worker`.